**Case study: a structured shift report, first without a tool and then with one**

A warehouse team wanted each supervisor's end-of-shift notes turned into a uniform record. Generating structured reports is one of the uses of Claude's structured outputs, along with extracting data from text or images, sorting content into categories and formatting API responses. The method matches extraction: describe the fields, and Claude answers with JSON that has them.

**Stage one.** The developer prototyped with the `ant` CLI and JSON outputs, the feature that sets the format of Claude's response:

```bash
ant messages create <<'YAML'
model: claude-opus-5-6
max_tokens: 1024
messages:
  - role: user
    content: >-
      Write a shift report from these notes: Lena supervised, dock 3
      was closed for an hour, and a follow-up is needed.
output_config:
  format:
    type: json_schema
    schema:
      type: object
      properties:
        supervisor: {type: string}
        summary: {type: string}
        follow_up_needed: {type: boolean}
      required: [supervisor, summary, follow_up_needed]
      additionalProperties: false
YAML
```

In the YAML, `format:` is indented under `output_config:` and contains `type: json_schema` and the `schema`. No tool was involved, and none was necessary, since JSON outputs work without strict tool use.

**Stage two.** The team later added a lookup tool and marked it `strict: true`, which enables strict tool use and guarantees schema validation on tool names and inputs. The existing `output_config.format` stayed in place, because the two features can share a request.

The reading code had to change. With both features enabled, Claude might begin with a `tool_use` block to call the tool or respond with the report JSON in a `text` block. The code now checks each block's type before handling it.